Managed Agents, the Claude product that supports the beta MCP connector alongside the Messages API, splits the setup of a Model Context Protocol (MCP) server between the agent and the session. The agent declares which MCP servers it uses. Each session then supplies the credentials by referencing a vault. Because of this split, no secret is written into the agent definition. Managed Agents support is listed for the Claude API, Claude Platform on AWS and Claude Models on Google Cloud (Anthropic managed).